The Life Sciences Marketplace for Claude Code, in the GitHub repository anthropics/life-sciences, lists four available skills, meaning domain-specific workflows that extend Claude's expertise. In the order the README gives them, they are Clinical Trial Protocol, Scientific Problem Selection, Clinical Trial Forecast and Binder Gauntlet. Each has its own plugin ID ending in `@life-sciences`.